**The `federation_rule` object (Claude API)**

A federation rule, returned by the Claude API with `type` set to `federation_rule`, is an authorization rule binding an external OIDC identity to Anthropic. It evaluates its match conditions against the verified JWT and mints an OAuth access token for the resolved target. Each minted token is scoped to a single workspace in which the rule is enabled. If the rule is enabled for more than one workspace, the caller picks the workspace at exchange time.